**What was the point of the "V2" interface in the TypeScript Agent SDK? I keep seeing it in older repos.**

V2 was an experimental session API, and its aim was to let you hold a conversation without async generators. With a generator-driven design, your code keeps generator state alive from one turn to the next and has to coordinate when each message is yielded. V2 dropped both requirements. Every turn stood alone as its own cycle: one `send()` call to pass a message, then one `stream()` call to read the reply.

The repos you're seeing target Agent SDK 0.2.x or earlier. TypeScript Agent SDK 0.3.142 removed the V2 interface, and it's no longer supported, so new work belongs on the `query()` API.